Two services at a fitness company parse the same workout logs into minutes per activity. The TypeScript one declares the field with Zod's `z.record()` and always gets `{}` back. The Ruby one uses a map-style field and fails with an error from the SDK.

One cause explains both symptoms. Structured outputs on Claude Platform hold Claude's response to a schema in which every object key is listed, and a map, dictionary or record type lists none. The Python and TypeScript SDKs send a `dict` or `z.record()` field as an object whose `properties` is empty, and Claude can return nothing but `{}` for that. The Java and Ruby SDKs raise an error.

The company tracks just three activities: running, cycling and swimming. Since the keys are known, the TypeScript service should replace the record with `z.object()` and name all three. In Python, the equivalent is a nested Pydantic model.